External Storage and storage destination are two labels for one object in Enterprise Frontier Safeguards (beta) customer-owned storage, the feature that keeps a workspace's Sealed Safety Data in a bucket in your own cloud account. The Admin API uses the first label and the Claude Console uses the second. Either way, the object is Anthropic's record of your bucket and not the bucket itself. For Google Cloud Storage, registering produces just that record and leaves Google Cloud untouched. Its job is to give the Claude Console the values it fills into your Terraform commands.